**Someone told me Strands Agents is open source and cuts down the repetitive code in agent projects. Is that right?**

That's correct on both counts. Strands Agents is an open source SDK. Anthropic's financial services guide to building autonomous AI agents describes it as accelerating how financial teams build autonomous agents powered by Claude, Anthropic's family of AI models. The speed comes from eliminating boilerplate code, which leaves the team to concentrate on business logic. The same guide lists the Strands Agents SDK as a way of building and running agents with minimal code.